Incident reports at a hospitality chain's facilities desk arrive all day, and Ramón wants AI agents to handle them in steps: sort the report, investigate, then decide on an action. Each step should start when the previous one finishes.

Anthropic's post on multi-agent coordination patterns, dated April 10, 2026, advises a message bus over shared state when agents react to events in a pipeline. In a message bus, agents subscribe to topics they care about and a router delivers matching messages; shared state instead has agents coordinate through a common store. The post favors the bus here because it is efficient at routing events to capable agents. Its illustration is a security operations system that processes alerts stage by stage, with each event triggering the next. Ramón's flow has that same staged shape, so he would have each agent subscribe to the events of its own stage.